A university librarian has years of recorded oral-history interviews sitting in storage. She wants transcripts of all of them and is happy to start the work and collect the results later.

The partner-built Zoom plugin for Claude, kept in Anthropic's GitHub repository anthropics/knowledge-work-plugins, has guidance for this case. Its scribe skill includes an example titled "Batch Job + Webhook Pipeline", found at `skills/scribe/examples/batch-webhook-pipeline.md`. The example gives a one-line rule for Zoom Scribe: "Use batch mode when you need to process stored archives asynchronously."

Her interviews are a stored archive, and she does not need an answer while she waits, so both parts of the rule apply. In batch mode she submits a job, receives a job_id, and later picks up the transcript outputs after polling or receiving a webhook.